An incident-response dashboard runs for different customers on different clouds. Its developer, whose organization is verified for Claude Mythos 5.2, hard-coded one model name and now needs to know where that string must change.

Only Amazon Bedrock differs. The ID `claude-mythos-5-2` applies on the Claude API, Microsoft Foundry, Claude Models on Google Cloud (Google managed) and Claude Models on Google Cloud (Anthropic managed). On Amazon Bedrock (bedrock-runtime) the ID is `global.anthropic.claude-mythos-5-2`. A plain Python lookup, with keys of the developer's own choosing, covers all five platforms:

```python
MODEL_IDS = {
    "claude_api": "claude-mythos-5-2",
    "foundry": "claude-mythos-5-2",
    "google_cloud_google_managed": "claude-mythos-5-2",
    "google_cloud_anthropic_managed": "claude-mythos-5-2",
    "bedrock_runtime": "global.anthropic.claude-mythos-5-2",
}
```

Claude Mythos 5.2 is available only to organizations verified through Anthropic's verification programs.